**Q: Okay, the RTMS start webhook reached my server and I'm skipping the SDK. Where do I connect, and what goes in my first message?**

Open a signaling WebSocket to the `server_urls` value in the webhook payload and send a handshake request. That is the flow in the manual quick start of the `zoom-rtms` skill (partner-built Zoom plugin, anthropics/knowledge-work-plugins) for Zoom Realtime Media Streams (RTMS). The `meeting_uuid` field holds either the meeting UUID or the Video SDK session ID. After the handshake, you handle responses and connect to the media WebSocket. Here `generateSignature` returns the hex HMAC-SHA256 signature:

```javascript
const { server_urls, rtms_stream_id } = payload;
const idValue = payload.meeting_uuid || payload.session_id;
const signature = generateSignature(CLIENT_ID, idValue, rtms_stream_id, CLIENT_SECRET);

const signalingWs = new WebSocket(server_urls);

signalingWs.on('open', () => {
  signalingWs.send(JSON.stringify({
    msg_type: 1,  // Handshake request
    protocol_version: 1,
    meeting_uuid: idValue,
    rtms_stream_id,
    signature,
    media_type: 9  // AUDIO(1) | TRANSCRIPT(8)
  }));
});
```